**Worked example: scaffolding a Below-tier photograph task**

A teacher's history lesson asks students to analyze a primary source. The steps below apply the social studies rules of Anthropic's `k12-lesson-differentiation` skill to the first task on the Below worksheet.

*Setting the entry point.* Below starts at the Concrete / Visual level: one source, which may be a photograph, map, artifact or heavily annotated short excerpt, with a scaffolded analysis frame. A photograph is chosen here. For comparison, At is Representational / Textual, with 1–2 sources (leveled text or a lightly annotated primary source) and structured questions. Above is Abstract / Argumentative, with 2–3 sources (full primary sources or complex secondary text) and an open synthesis or argument task.

*Matching the thinking type.* Primary source analysis maps to a guided annotation frame. Chronological reasoning would have called for an annotated timeline or cause-effect chain organizer, geographic reasoning for a labeled map with structured guiding questions, and civic argument for a CER (Claim-Evidence-Reasoning) frame.

*Building the frame.* The worksheet uses HAPP: Historical context, Audience, Purpose, Point of view. Each part carries a prompt and no pre-filled answer. SOAPS (Source, Occasion, Audience, Purpose, Subject) would also have been acceptable.

*Considering a second scaffold.* Printing SOAPS beside HAPP would have students repeat largely the same annotation work, so it is dropped. The skill allows a second scaffold only when it brings a genuinely different mode.

*Checking the cap.* Embedded scaffolds are limited to 1–2 per task. The HAPP frame is printed directly on the task, so it counts as one. A vocabulary box and sentence supports at the top of the worksheet are header-level features and do not count. Teacher-side tools, such as conferring prompts and tiered texts available on request, are also excluded from the count.